Token spend in Claude Managed Agents (beta) grows with every agent that a dynamic workflow run uses. That cost is worth paying when hundreds of documents must be processed, and it isn't needed when a user wants one or two files read. Runs are therefore reserved for tasks that call for them, and the agent's `system` prompt draws the line between the two kinds. Wording that erases the line, "always use a workflow run" being the example, should never appear there.